**`cma-server-admin` ships in the 0.20.0 archive**

`cma-server-admin` comes with the release archive of self-hosted Claude Managed Agents 0.20.0, the `.tar.gz` file that you upgrade from. It is the tool to switch to if you relied on `find-message` in the old admin CLI (command-line interface). That command worked with 0.18.0 and fails on 0.20.0, so take the admin tool from the new archive.